Part 5 of the cold-start-interview skill, called "Seed documents" and planned for 3-4 minutes, asks the user to share existing material that the ai-governance-legal plugin in Anthropic's claude-for-legal repository can learn from. Five kinds are requested, if they exist: an AI or acceptable use policy; a prior AI impact assessment or AI risk assessment, even a rough one; key vendor AI agreements or AI addenda; a model inventory or AI system register, even a spreadsheet; and an allowlist or blocklist, meaning approved tools, prohibited tools or a tiered approved vendor list.